**A bare name in `disallowed_tools` removes the tool**

`disallowed_tools=["Bash"]` in the Python Claude Agent SDK is a deny rule written as a bare name, meaning the tool name with no pattern in parentheses. Its effect is to remove the `Bash` tool definition from the request. Instead of having its calls denied one at a time, the built-in tool is hidden from Claude entirely. The TypeScript equivalent uses `disallowedTools`:

```typescript
const options = {
  disallowedTools: ["Bash"]
};
```